An unreadable `.git` entry is not given the benefit of the doubt in Claude Code. If a directory proposed as a worktree, meaning the isolated checkout for a session or subagent, has a `.git` entry that Claude Code cannot read, Claude Code does not presume the directory is safe to work in. It declines the directory, which stays on disk, and reports an error starting with `Refusing to use <path> as an isolation worktree`.